**`auth.claude.com` and scopes that an app lacks**

`auth.claude.com` checks each pushed authorization request against the scopes of the OAuth app that sent it. In the Claude Platform OAuth beta, which Linked billing uses, a request for a scope that the app doesn't have is refused with `invalid_scope`. A request can also be refused during the few minutes after the app's scopes change, before the change has reached `auth.claude.com`. That second refusal is a matter of timing: wait, then send the request again.